Lucía, a platform engineer at an insurer, had catalogued her five specialist agents but left out the component that reads each message and picks which specialist answers. It seemed like plumbing to her.

In the audit step of Anthropic's single-agent-loop-kit, that component belongs in the inventory. The router, orchestrator, intent classifier or planner in front of the subagents gets its own row with the verdict `main`, because it is what becomes the single agent loop. The kit notes that its prompt is usually the longest in the system and holds the rules every team added.

The audit also notes the "glue": the code that decides which agent runs, passes context between agents and stitches their answers together. Most of it goes away as subagents fold, meaning as they turn into skills and tools in the main agent.